Students using a language-tutoring app complain that the tutor starts from zero at every lesson. The developer's workaround is a growing notes file that she pastes into the first message each time.

Memory stores in Claude Managed Agents (beta) give an agent persistent memory across sessions. A store is attached to a session as a `memory_store` session resource. Stores support preconditions, versions and redaction. On self-hosted sandboxes, where tools execute in your own infrastructure, the SDK worker syncs a local copy of the store.

Beta headers differ by call. The SDK sets `agent-memory-2026-07-22` automatically on `client.beta.memory_stores.*` calls. Adding `managed-agents-2026-04-01` to a memory store request, so that both headers are sent, returns a 400. Attaching a store to a lesson's session is a session call, and it still uses `managed-agents-2026-04-01`.